**Why a hook's allow rule for an MCP tool doesn't match**

When a Claude Code `PermissionRequest` hook adds an allow rule for an MCP tool through a permission update entry and the rule never matches, check the rule object for a specifier. Such a rule has to name the tool and nothing more. For the tool `mcp__github__get_issue`, the working form is `{ "toolName": "mcp__github__get_issue" }`. The key that must be left out for MCP allow rules is `ruleContent`.